**I paste a lot of text from web pages into Claude Code, and a colleague said it can hide instructions I can't see. Is there any protection?**

Yes. Some Unicode characters, including tag characters, bidirectional controls, and zero-width spaces, are drawn as nothing by a terminal. Claude Code strips them when you press Enter, before anything is sent, so copied text can't carry instructions your terminal never displayed. The cleanup covers what's in the prompt and also the contents of any collapsed pasted-text reference the prompt includes.

Two kinds of invisible character are preserved: the joiners used in writing Persian and Indic scripts, and the selectors inside emoji sequences.